**Q: I fetched a PagerDuty schedule and I'm reading `schedule_layers` to see who's really covering tonight. That's the right field, isn't it?**

No, `schedule_layers[]` is the raw rotation config. According to the endpoint reference in the pagerduty-api skill of Anthropic's claude-tag-plugins repository, `GET /schedules/{id}` returns three parts: `schedule_layers[]`, `overrides_subschedule` and `final_schedule`. The last one, `final_schedule`, is what is actually in effect after overrides are applied, so read that to see tonight's coverage.

Pass `since` and `until` as ISO-8601 timestamps to scope the rendered entries to the window you care about. The endpoint also accepts a `time_zone` parameter.